**Q: What URL do Claude batch jobs go to, and what's the equivalent in the Python SDK?**

The REST endpoint of Claude's Message Batches API, which processes Messages API requests asynchronously, is `POST /v1/messages/batches`. With the Anthropic Python SDK you don't write that path yourself. Create a client with `anthropic.Anthropic()` and use the methods under `client.messages.batches`:

```python
import anthropic

client = anthropic.Anthropic()
batches = client.messages.batches
```

The attribute chain mirrors the URL: `messages`, then `batches`. Submitting a batch is `client.messages.batches.create(...)`, checking on it is `client.messages.batches.retrieve(...)`, and reading the outcomes is `client.messages.batches.results(...)`.